Tomás, a security researcher, believes that one schema type in the Model Context Protocol (MCP) specification could be abused. He has a theoretical argument only, and he wants the type taken out faster than the usual year.

The route he is looking for is expedited removal, part of the MCP Feature Lifecycle and Deprecation policy, and it demands an "active security risk". The policy defines this term narrowly. There must be a vulnerability with either a published security advisory or documented in-the-wild exploitation, and no in-place mitigation may exist for it. A theory with neither an advisory nor recorded exploitation falls short, as does a flaw that can be mitigated in place. Tomás can still propose ordinary deprecation, since a security risk that cannot be mitigated in place is among the accepted grounds; the twelve-month minimum would then apply.